Ben, the office manager at an architecture studio, has pasted the staff's salaries into a conversation with Claude and received a table showing who is below, at or above their pay range. He asks himself where those results live and how freely to pass them around.

The `/comp-analysis` skill in Anthropic's HR plugin, from the anthropics/knowledge-work-plugins repository, speaks to both points in its third tip: "Keep data confidential". The reason given is that compensation data is sensitive. The skill's Band Analysis template, for instance, lists employees by name next to their current base pay. The skill also states, "Results stay in your conversation." For Ben, the advice is to treat both the salaries he pasted and the table he received as confidential.